**Q: Research, web search, extended thinking: aren't these basically the same thing in Claude?**

They do different jobs. Web search runs in real time and supplements Claude's knowledge with current information, so it fits when you need something up to date. Research is a deep research mode: Claude searches the web and synthesizes what it finds into a comprehensive report. Extended thinking is step-by-step reasoning for complex problems. In practice, choose web search for current information, Research when you want a full report built from web findings, and extended thinking when the problem is hard and needs to be reasoned through.